Mei-Ling, a part-time bookkeeper for a ceramics shop, has been comparing the store's order total directly with its bank deposits. A discrepancy appears each month and she cannot trace it. She wants a method that ties out.

For Shopify stores, the month-end-prep skill in Anthropic's Small Business plugin pulls three things separately:

- **Orders**: gross, by date
- **Payouts**: net, by settlement date
- **Fees and refunds**: the difference between the two

It then runs two different reconciliations. Payouts are reconciled to the bank, and orders are reconciled to revenue. The skill warns that conflating these two produces a phantom discrepancy every month, which describes Mei-Ling's comparison of gross orders with net deposits. Her fix is to match deposits against payouts by settlement date and to match orders against revenue on their own.